Does writing a custom summarization prompt hide past reasoning from the summarizer? That depends on the kind of compaction. On models with preserved thinking, threshold compaction drops earlier thinking from view once custom instructions are given. The other kind reads every part of the conversation, thinking too, whether it runs on the server's prompt or on custom `instructions`. That second kind is on-demand compaction, a Claude API beta labeled `compact-2026-09-04`.